**One developer uses Claude Code all day, yet I find none of her sessions in the Compliance API. Is the export broken?**

Check how her Claude Code signs in and where it runs before blaming the export. The Compliance API excludes Claude Code usage that authenticates with a Claude Console Developer API key, and it excludes usage run through any cloud platform. Either condition alone keeps the usage out.

A third possibility is a Claude Code cloud session, which runs on cloud infrastructure instead of her machine. The remote session endpoints return such a session only when it belongs to a project in the new projects experience. Local sessions under zero data retention are absent as well.